**I'm new to this. When I pull Compliance API activities hour by hour, how do I set the boundaries so that I neither skip nor repeat events?**

Bound each Activity Feed window with `created_at.gte` at the bottom and `created_at.lt` at the top, and carry each window's `lt` value forward as the next window's `gte`. Consecutive windows then tile with no gap and no overlap:

```text
Window 1: created_at.gte=2026-04-20T07:00:00Z  created_at.lt=2026-04-20T08:00:00Z
Window 2: created_at.gte=2026-04-20T08:00:00Z  created_at.lt=2026-04-20T09:00:00Z
```

Timing matters as well. Keep `created_at.lt` at least 1 minute in the past, so that every activity in the window is already queryable when you ask. In this example, request window 1 no earlier than 08:01 UTC.